A developer who wants the Claude Code CLI in a dev container edits `devcontainer.json` and puts one entry in its `features` block:

```json
"features": {
    "ghcr.io/anthropics/devcontainer-features/claude-code:1": {}
}
```

That entry points to the Claude Code Dev Container Feature, id `claude-code`, from the GitHub repository anthropics/devcontainer-features. The key ends in `claude-code:1`, and the value paired with it is `{}`.